**Are custom skills lost when upgrading Claude Team to Enterprise?**

Members who built custom skills on a Claude Team plan don't need to recreate them after their organization migrates to Enterprise, even if the skills can't be reached at first. The organization retains them, and they return when an admin re-enables skills on the Enterprise plan. This holds for every capability that Enterprise turns off by default: the data remains in place while the setting is off, and switching the setting on brings back existing content instead of starting from scratch.